A policy owner in human resources receives a proposed rewrite of a policy and assumes the related item on the compliance list will now clear itself. Two weeks later it still shows as open, and she asks whether something is broken.

Nothing is broken. The gap-surfacer skill in the regulatory-legal plugin of Anthropic's claude-for-legal repository tracks gaps, meaning shortfalls between policies and regulations, but it does not close them on its own. Closing requires two things: the resolution note, and the human action that the note describes.

The skill's own example shows the pair:

```
/regulatory-legal:gaps --close GAP-001
Resolution: "Policy updated v2.3, approved [date]"
```

Here people must actually have updated and approved the policy, and someone must write the note that says so. A redraft from `/regulatory-legal:policy-redraft` is only a proposal for the policy owner's review. Once the change is made, the close command records it.